**Q: How do I describe a new action and its inputs in the email-agent demo from anthropics/claude-agent-sdk-demos? I want one that adds a named item to my UI state.**

Create a TypeScript file in `agent/custom_scripts/actions/`, for example `update-my-state.ts`, and export a `config` typed as `ActionTemplate`. It carries `id`, `name`, `description`, `icon` and `parameterSchema`. The inputs are declared in `parameterSchema`, an object with `type`, `properties` and `required`:

```typescript
export const config: ActionTemplate = {
  id: 'update_my_state',
  name: 'Update My State',
  description: 'Update the state and show component',
  icon: '📝',
  parameterSchema: {
    type: 'object',
    properties: {
      name: { type: 'string', description: 'Item name' }
    },
    required: ['name']
  }
};
```

This schema defines one required string parameter, `name`. The same file also exports the `handler` function that does the work.